# Decision guide: matching a PDF request to a recipe in Anthropic's `pdf` skill

**Is a PDF involved at all?** The `pdf` skill in Anthropic's anthropics/skills repository is meant for any work with PDF files; a user mentioning a .pdf file or asking to produce one is enough. Its stated scope takes in text and table extraction, merging, splitting, rotation, watermarks, new documents, form filling, encryption and decryption, image extraction, and OCR that makes scanned PDFs searchable.

**Which file answers the request?**
- A form to fill out: Claude is to read FORMS.md and follow its instructions.
- Advanced features, JavaScript libraries or detailed examples: these are in REFERENCE.md.
- Essential operations with Python libraries or command-line tools: SKILL.md itself, the "PDF Processing Guide", covers them.

**Several PDFs must become one.** Use pypdf. Create a single `PdfWriter()`, open each input with `PdfReader`, pass every page to `writer.add_page(page)`, and save in `"wb"` mode:

```python
with open("merged.pdf", "wb") as output:
    writer.write(output)
```

**Tables must end up in Excel.** Use pdfplumber with pandas. Each non-empty table is converted with `pd.DataFrame(table[1:], columns=table[0])`, which treats the first row as the header, and appended to `all_tables`. When that list holds anything, the frames are joined and saved:

```python
if all_tables:
    combined_df = pd.concat(all_tables, ignore_index=True)
    combined_df.to_excel("extracted_tables.xlsx", index=False)
```

**A basic new PDF is needed.** Use reportlab's canvas, drawing text with `drawString` and lines with `line` before calling `save()`:

```python
from reportlab.lib.pagesizes import letter
from reportlab.pdfgen import canvas

c = canvas.Canvas("hello.pdf", pagesize=letter)
width, height = letter
c.drawString(100, height - 100, "Hello World!")
c.save()
```